**Getting in-house plugins to the whole team**

Marisol runs operations at a logistics firm whose engineers have built several Claude plugins for shipment planning. For months she has answered the same chat message, "where do I get the routing plugin?", by pasting links by hand.

Organization plugin sync on claude.ai replaces that routine. An Owner syncs the GitHub or GitLab repository that holds the plugins to the **Plugins & skills** page in **Organization settings**, a page that may instead be named **Plugins**. The organization sets each plugin's availability.

Members then look in one place, **Customize > Plugins**, and see the plugins with the availability that was set. Some members' sidebars show **Plugins** where others show **Customize**, and those members find the same plugins under **Plugins**. Marisol's reply to the next question can be a single menu path.